**Can the Claude Analytics API tell me what kinds of artifacts people are creating?**

It can, through Get Artifact Activity. This organization Analytics endpoint of the Claude API returns artifact-creation activity for a given day, broken out by MIME type:

```
GET /v1/organizations/analytics/artifacts
```

The canonical MIME type has 8 values, including `other`, and it is crossed with whether an artifact is shared or private. The response is the full set of non-empty buckets and is not a ranked or paginated list. Claude Code and Cowork artifacts report under `text/html` and are counted from 2026-08-17 onward, while earlier days contain claude.ai chat artifacts only.